A chief financial officer is drafting the case for an AI budget and has filled it entirely with cost savings. A colleague asks whether that misses the larger prize. Mark Greatrex, president of Cox Communications, took the colleague's view for his own company in a June 25, 2026 Q&A with Anthropic. He said the revenue side was the one he wanted to crack, and that his expectation was that "70 to 80% of the value will come through effectiveness, not efficiency." His reasoning rested on what Cox sells: its services are high-margin, so if the company can drive volume and revenue growth, that growth will dwarf any cost savings. Greatrex said he was looking for demand generation and sales conversion. The figure was his expectation for Cox, not a measured result.